**Decision guide: local, cloud or application work with the SingleStore plugin**

The official SingleStore plugin for Claude Code, made by SingleStore and listed in the Claude plugin marketplace, combines a hosted MCP (Model Context Protocol) connection, schema exploration, read-only Starter queries and local Docker helpers. Which part fits a task depends largely on where the database will run and what needs to talk to it.

**Do you want SingleStore running locally for development?** Use the slash command `/singlestore-local`. It explains how to run SingleStore Free in Docker for local development.

**Are you heading to the cloud or to production?** The skill `singlestore-cloud-deploy` is meant for that situation. It covers a user who wants to:

- deploy SingleStore to the cloud,
- go to production,
- use SingleStore Helios or create a Helios cluster,
- host a managed SingleStore service.

**Have you outgrown a local setup?** Migrating from a local SingleStore is also listed under `singlestore-cloud-deploy`. A developer who started with the Docker instructions from `/singlestore-local` would therefore turn to this skill for the move.

**Is the question about your code or tools rather than hosting?** Connecting an app, driver, ORM, framework or tool to SingleStore is the job of `singlestore-integrations`. The same skill is intended for questions about how a specific connector works.